Slack defaults are the third of four precedence levels for Claude Tag Bundles, the collections of domain entries (allow and block rules) and credentials. A Bundle attached to your Slack defaults covers every workspace. In an Anthropic-hosted environment, Agent Proxy reaches that level only when no channel or workspace Bundle has matched the request, and it checks it ahead of wider attachments such as your organization. A claude.ai rule that applies a Bundle in many channels does not belong here: that Bundle ranks at the first level, the channel. The Claude Tag API is in beta for Claude Enterprise organizations only.